**The analyzer picks its own reading strategy**

The analyzer, the subagent that proposes changes in eval hill-climbing of a Claude-powered app, follows no prescribed reading order. It first scans the train scores to choose transcripts, then proceeds however it likes. Options include sorting by the metric the round targets, diffing low scorers against high scorers, correlating across metrics, and spotting cases that have stayed flat across rounds.